**Scope of Claude Desktop's policy status check on the device**

Policy status on the device, available in Claude Desktop 5.1231.0 or later, tests whether Claude Code managed settings replace the organization's Claude Desktop policy for sessions in the Claude and Code tabs that start Claude Code on the computer. Two kinds of session fall outside it. A session over SSH has its own check, called policy status on the remote host. A Code session in WSL also has its own check, called policy status in WSL.